**Show me the follow-up request for a Claude message thread in Python. Where does the previous id go, and what gets dropped?**

The id goes in `thread`, as `previous_message_id`, and you drop `system`, `tools`, and the earlier messages. With the Anthropic Python SDK and the message threads beta:

```python
client = anthropic.Anthropic()

first = client.beta.messages.create(
    model="claude-opus-5-6",
    max_tokens=1024,
    cache_control={"type": "ephemeral"},
    system="You are a support agent for Acme. Keep replies short.",
    messages=[{"role": "user", "content": "Hi! I have a question about an order."}],
    thread={"type": "create"},
    betas=["message-threads-2026-08-12"],
)

second = client.beta.messages.create(
    model="claude-opus-5-6",
    max_tokens=1024,
    cache_control={"type": "ephemeral"},
    messages=[
        {"role": "user", "content": "How long does standard shipping usually take?"}
    ],
    thread={"type": "continue", "previous_message_id": first.id},
    betas=["message-threads-2026-08-12"],
)
```

`first` is the turn-1 response, created with the full conversation and the system prompt, which the thread keeps. The model, the top-level `cache_control`, and the betas repeat with unchanged values. A third turn would continue from `second.id`.